**`BetaLocalFilePolicy` cannot follow a browser to another host**

`BetaLocalFilePolicy` (`BetaNodeFilePolicy` in TypeScript) is the path check that ships with the beta browser toolset in the Claude Python and TypeScript SDKs. It examines paths on the filesystem of the process running the SDK. A remote browser, one that shares no filesystem with that process, reads and writes its own files, so the check gives it no protection. The SDK also has no means of noticing that a browser is remote. Leave `file_upload` off in that setup unless your driver provides its own `BetaFilePolicy` that checks upload paths where the browser runs.